**Questions about surprising values in Compliance API effective settings**

These questions come up when reading the Claude Compliance API's Get effective organization settings endpoint, which reports the settings in force for one organization linked under your parent organization.

*An administrator switched on the IP allowlist. Why is `ip_allowlist_enabled` false?*
That row is `true` only when two conditions hold together: the allowlist is on, and it contains at least one active range. An allowlist that is on with no active range does not report `true`.

*Why is `code_execution_network_egress_enabled` false when egress was saved as allowed?*
Check code execution itself. Whenever code execution is off, the egress row reads `false`.

*A SCIM (System for Cross-domain Identity Management) mode was configured. Why doesn't `sso_provisioning_mode` show it?*
The configured SCIM mode is reported only while directory sync is enabled.

*Is the endpoint wrong in these cases?*
No. It returns the enforced state, not the last-stored configuration. Regulatory restrictions such as HIPAA, feature-availability rules, organization-type defaults, and dependencies between features are all applied first, so the result can differ from an administrator's choices.

*One organization returns a row that another lacks. Is the setting off there?*
Absence does not mean "off". A setting is left out of the `settings` list when that organization's administrators cannot change it, either because Anthropic policy controls it or because it is unavailable to the organization. Read a missing row as "not controllable by this organization's administrators".

*The value differs from yesterday's call. Can the endpoint return yesterday's value?*
It cannot, because nothing is snapshotted and each response describes the moment of the read. Changes to most of these settings appear as events in the Compliance API's Activity Feed, which is where you audit who changed what and when.